Dmitri inherited an add-on in his consultancy's Claude organization from a colleague who left, and he cannot find the files for one older release. His first call gave him a version object, not the content he was after.

The Anthropic Python SDK has two beta methods for a single plugin version. `client.beta.organization.plugins.versions.retrieve(version, *, plugin_id, **params)` calls GET /v1/organizations/plugins/{plugin_id}/versions/{version} and returns a `BetaPluginVersion`. For the content, Dmitri needs `versions.download(version, *, plugin_id, **params)`, which calls GET /v1/organizations/plugins/{plugin_id}/versions/{version}/content and returns a `BinaryAPIResponse`. In both signatures `version` comes first, and `plugin_id` has to be passed by keyword. Below, `client` is the SDK client and the dictionaries hold further keyword parameters.

```python
versions = client.beta.organization.plugins.versions
info = versions.retrieve(version, plugin_id=plugin_id, **retrieve_params)
content = versions.download(version, plugin_id=plugin_id, **download_params)
```